**The dangerous `rm` and `rmdir` prompt in bypass permissions mode**

The dangerous `rm` and `rmdir` prompt behaves differently in bypass permissions mode as of Claude Code 2.1.309. In the Desktop app and VS Code, the command is denied at once and a rewrite hint is given. The stated purpose of the change is that unattended sessions keep going.